**Q: I assumed a `-32042` error from an MCP server would be followed by a separate `elicitation/create` request, so my client just logs the error and waits. Nothing comes. Why?**

The error takes the place of that request. Under MCP proposal SEP-1036 (created 2025-07-22), returning a `URLElicitationRequiredError` (code `-32042`) is equivalent to sending `elicitation/create`, and the client must treat it that way. A server may choose the error instead of a separate request to make clear that the URL mode elicitation, which sends the user to an external URL, is directly related to the client request that failed.

After the elicitation completes successfully, for example once a completion notification arrives, your client may retry the failed request automatically. SEP-1036 records the accepted design as a Final proposal; the current MCP specification governs.